The `type` and `id` fields in the example response of the Claude API's Get Invite endpoint identify what the returned object is and which organization invite it represents. The `type` value is `"invite"`, and the `id` value begins with the prefix `invite_`. This excerpt shows both fields:

```json
{
  "id": "invite_015gWxCN9Hfg2QhZwTK7Mdeu",
  "type": "invite"
}
```